**`status.healthy: false` on a customer-owned storage bucket**

A `false` value in `status.healthy` means the bucket failed the latest Anthropic daily check that reached a result. The field comes from the Claude Admin API request `GET /v1/organizations/external_storage/{external_storage_id}` (header `anthropic-beta: efs-2026-10-01`). It calls for three steps:

1. Tell your Anthropic account team at once, one time per failure, because Sealed Safety Data that doesn't reach the bucket might be lost.
2. Fix the bucket.
3. Get the bucket again about a day after `status.last_checked_at`, the time of that check. If the value remains `false`, go back to step 2.